A progress display that relies on small, steady pieces of tool input can stall and then jump on the Claude API, despite `eager_input_streaming` being enabled for fine-grained (unbuffered) tool streaming. One kind of tool is allowed to behave this way. Its input may be delivered in bigger portions or in one batch as the call ends, and its block may be left open holding truncated input. That kind is the strict tool.